A `tool_use` content block is the form that a strict tool call takes in a Claude API response. It holds the tool's `name` and, in `input`, the validated arguments, which Python SDK code reads from `response.content[x].input`. When `claude-opus-5-6` is asked "What's the weather like in San Francisco?" with a `get_weather` tool marked `strict: true`, the block is:

```json
{
  "type": "tool_use",
  "name": "get_weather",
  "input": {
    "location": "San Francisco, CA"
  }
}
```

The `input` is guaranteed to follow the tool's `input_schema` when the stop reason is `tool_use`.